While tidying up in one terminal, Jonas, a site reliability engineer, stops several old Claude Code jobs. In a second terminal he opens one of those same jobs, and this line appears:

```text
Session <id> was stopped while the respawn was in flight
```

The job is a background session whose process wasn't running, so opening it made Claude Code begin a restart, called a respawn. Before the restart finished, another Claude Code process stopped the session, in this case the `claude stop` from his first terminal. Claude Code leaves the session stopped.

If Jonas meant to stop it, he has nothing more to do. If the stop wasn't intended, he opens the session's row again in agent view, or restarts it from the shell:

```bash
claude respawn <id>
```